A mixed-turn response from the Claude API holds a `server_tool_use` block (a tool Anthropic runs) and a `tool_use` block (a tool the developer runs), with no result for the first:

```json
{
  "stop_reason": "tool_use",
  "content": [
    { "type": "text", "text": "I'll fetch the article and check your system at the same time." },
    {
      "type": "server_tool_use",
      "id": "srvtoolu_01HxbWnMRmbWyMfUtJKC45rA",
      "name": "web_fetch",
      "input": { "url": "https://example.com/article" }
    },
    {
      "type": "tool_use",
      "id": "toolu_01PjgRJLbXrXEMZwDNYLnBqk",
      "name": "run_command",
      "input": { "command": "uname -a" }
    }
  ]
}
```

The next user message must consist solely of `tool_result` blocks, one per client `tool_use` block. Here that is a single block for `toolu_01PjgRJLbXrXEMZwDNYLnBqk`, and the `srvtoolu_` call gets none.